Dev has wired three outside services into his travel-planning assistant. When the language model asks for an action, his code picks the service through a long chain of if-statements that he must edit for every addition.

With the Model Context Protocol (MCP), the AI application creates one MCP client, a component holding a dedicated connection, for each MCP server that offers tools. Executing a tool then follows a short pattern, shown here as Python pseudo-code:

```python
# Pseudo-code for AI application tool execution
async def handle_tool_call(conversation, tool_name, arguments):
    client = app.find_mcp_client_for_tool(tool_name)
    result = await client.call_tool(tool_name, arguments)
    conversation.add_tool_result(result.content)
```

The first line finds the client responsible for the named tool. The second awaits the call with the model's arguments. The third adds `result.content` to the conversation so that the model sees the outcome. Because this is pseudo-code, Dev adapts the names to his own application.